**If Claude generates an app for me and I deploy it on Netlify Enterprise, I still have to stand up my own backend infrastructure for things like forms and storage, right?**

No, going by the Claude Marketplace listing for Netlify Enterprise. The listing says that five backend capabilities come built in: serverless functions, edge functions, forms, identity and data storage. It summarizes the offer as "Add backend capabilities without infrastructure". The result that it claims is that Claude-generated apps work end to end on day one. Forms and data storage, the two needs raised in the question, are both on the list of built-in features, alongside identity and the two kinds of functions.